A constructor call with no arguments is enough to build a Claude API client in Ruby, provided the key is in the environment:

```ruby
anthropic = Anthropic::Client.new
```

This works because the Anthropic Ruby SDK reads `ANTHROPIC_API_KEY` by default. The longer form, `Anthropic::Client.new(api_key: ENV["ANTHROPIC_API_KEY"])`, spells out that default through the `api_key` argument, which is optional in this case.